Deciding whether a workflow calls for a skill or for Model Context Protocol (MCP) comes down to one question: is the need an explanation or an access path? Explaining to Claude how a task is done points to a skill. Needing Claude to reach something, such as an external system, points to MCP. Anthropic gave this test on December 19, 2025, in the article "Extending Claude's capabilities with skills and MCP servers."